**Parsing input-change reports so that new types don't break your client**

Code that reads the beta Messages API's report of altered input should skip unfamiliar entries, since the set of entry types can grow. Today a parser needs only two cases, one for a block removed from the prompt and one for a block that failed a check but was still shown to the model. Either case carries `type`, `path` and `reason`. The array is `input_transformations` (header `anthropic-beta: thinking-binding-controls-2026-08-01`), and the two `type` values are `thinking_dropped` and `thinking_mismatch_allowed`.

```python
for entry in body.get("input_transformations") or []:  # body: parsed JSON response
    if entry["type"] not in ("thinking_dropped", "thinking_mismatch_allowed"):
        continue
    print(entry["path"], entry["reason"])
```